**Q: My entity compliance tracker has a pile of filings marked unknown or overdue. Is there a quick way to clear them?**

A: Run the bulk status sweep. It belongs to the entity-compliance skill in the corporate-legal plugin of Anthropic's claude-for-legal GitHub repository:

```
/corporate-legal:entity-compliance --sweep
```

The sweep goes through each entity whose status is `unknown` or `overdue` and asks for current information one at a time, using this prompt:

> [Entity] / [State] / [Filing type] — currently showing as [status].
> Has this been filed? If yes, when and what was the fee?

Claude updates the tracker after each confirmation rather than once at the end. When the sweep is finished, it produces a completion summary.